**Worksheet: values to settle before you open Connect storage**

Fill this in ahead of connecting a Google Cloud bucket for customer-owned storage in Enterprise Frontier Safeguards (EFS), which is in beta. Three of the answers lock when you click **Continue** in the Claude Console's **Connect storage** dialog.

**1. Platform: ________**
On Claude Platform you choose **Google Cloud Storage** as the provider. Claude Models on Google Cloud (Anthropic managed) skips that question and prefills the number of the project whose organization will use the bucket. If it behaves any other way, you're in the wrong organization and should open the Claude Console from that project.

**2. Project number (locks): ________**
Look at who holds roles on this project. Viewers can download objects from every bucket in it, including any Transcripts and Safety Case files, which are unsealed and readable. Editors and Owners can alter or delete objects too. Let the project serve a second Anthropic organization only if that access is acceptable to you.

**3. Bucket name (locks): ________**
Pick a new name that's unlikely to be in use.

**4. Region (locks): ________**
The dialog starts at `us-east5`. Whichever region you end up with, `constraints/gcp.resourceLocations` must allow it.

**5. Project ID: ________**
The dialog asks for the ID after you select **Terraform**. It's a separate entry from the number.

**6. Empty folder: ________**
Download `customer-bucket-setup-gcs.tf` here and run the setup commands from it. The dialog shows the two `terraform` commands with your values.

Correcting items 2, 3 or 4 later means deleting the storage destination and connecting it again.